Anthropic's `k12-check-for-understanding` skill sets a fixed layout for the slide deck version of its formative math check. It tells Claude to give each item its own slide, holding the prompt, any figure and the choices, "large enough to read from the back of the room." The deck carries nothing else. Answers and notes for the teacher are both kept off it.